# Decision Guide: Which Credential Does Each Anthropic Terraform Resource Need?

The Anthropic Terraform provider has no single credential that suits every resource. The right one depends on what the configuration manages. In this guide, a profile is an `ant` CLI profile, and `org:admin` and `workspace:manage_tunnels` are scopes that a profile can carry.

**Managing workspaces, workspace members, external keys, or external storage?** Either a profile with the `org:admin` scope or an Admin API key works.

**Managing organization webhooks?** Use an Admin API key. A profile with the `org:admin` scope also works, on the condition that the profile is tied to the default workspace.

**Managing service accounts or federation?** Use a profile with the `org:admin` scope.

**Managing telemetry destinations?** Use a profile with the `org:admin` scope here as well. An Admin API key has only partial access: it can read telemetry destinations, but it can't create, change, or delete them.

**Managing RBAC, plugin marketplaces, or Claude Tag?** These call for an Enterprise Admin API key that has the scopes for the feature in question.

**Managing Claude Managed Agents resources?** Use an API key or a profile for the workspace.

**Managing MCP tunnels or their certificates?** Use a federation profile, and give it either the `workspace:manage_tunnels` scope or the `org:admin` scope.

A configuration that mixes these groups has to meet each requirement. For example, one that creates both a workspace and a telemetry destination can use an `org:admin` profile for both, while an Admin API key would cover only the workspace.